**Reference: environment variables touched by Claude Code 2.1.110 and 2.1.111**

Claude Code, Anthropic's agentic coding tool, takes part of its configuration from environment variables. These entries cover variables that were added or given new effects in two releases.

**`CLAUDE_CODE_USE_POWERSHELL_TOOL`** (2.1.111). On Windows, where the PowerShell tool began a progressive rollout, this variable opts in or out. On Linux and macOS, setting it to `1` enables the tool, and `pwsh` must be on PATH.

```bash
CLAUDE_CODE_USE_POWERSHELL_TOOL=1
```

**`OTEL_LOG_RAW_API_BODIES`** (2.1.111). This new variable is meant for debugging. It emits full API request and response bodies as OpenTelemetry log events.

**`CLAUDE_CONFIG_DIR`** (2.1.111). When it is set, `/setup-vertex` and `/setup-bedrock` show the actual `settings.json` path. Those two commands also began seeding model candidates from existing pins on a re-run and offering a "with 1M context" option for supported models.

**`TRACEPARENT` and `TRACESTATE`** (2.1.110). SDK and headless sessions started reading these from the environment for distributed trace linking. The same release made the Bash tool enforce its documented maximum timeout rather than accept arbitrarily large values, and had `--resume` and `--continue` resurrect scheduled tasks that have not expired.

**`CLAUDE_CODE_ENABLE_AWAY_SUMMARY`** (2.1.110). Setting it to `0` opts out of session recap, which this release turned on for users with telemetry disabled. `/config` offers the same opt-out.